"Merge queue stalled" is an acceptable name for a group of incidents in Anthropic's oncall-kit and "the Redis bug" is not, since these groups, called failure classes, are labeled by symptom instead of root cause. Claude is asked to aim for 3–7 of them, together accounting for ≥80% of the resolved incidents it gathered within the agreed scope. Incidents that fit nowhere are left on an `uncategorized` list. The clustering belongs to Mine, Phase 1 of the kit's `oncall-setup` skill.